The system prompt is the first layer of a Claude Code request, and a change to it invalidates the entire prompt cache. The cache matches on the prefix, the start of the request, so once the system prompt differs, all later content sits behind a different prefix. An addition to the conversation layer, which comes last, has no such effect: the system prompt and project context stay cached.